# Decision guide: what to show while Claude is thinking

An application built on Claude Platform has several ways to tell users what is happening during a long task. The right one depends on the product you call and on how much of the reasoning users should see.

**First, which product?** With Managed Agents, follow the agent's progress through session events. Thinking titles are not offered there: an agent has no `thinking` field, and so there is no display setting to change. Titles exist only on the Messages API.

**On the Messages API, what should users read?**

| Goal | Feature |
| --- | --- |
| A status line during the reasoning, without the reasoning | Thinking titles (beta) |
| The reasoning itself | A summary of the thinking |
| Only the notes between tool calls | Progress updates |

Thinking titles are short streamed lines stating what Claude is currently working on. They fit best when your app streams its responses and people would otherwise wait with no text on screen. They are requested by setting `thinking.display` to `"titles"` and sending the beta header `thinking-display-titles-2026-12-01`.

**Do you want a status line and a summary together?** One request can't deliver that. Titles replace the summary in each thinking block, so pick one per request.

**Does code need to act on the progress text?** Titles are a poor basis for that. Their wording, their number and even their language can change, so they should be displayed to people and never parsed.